**Finding what one writer changed in a memory store**

When the question is which changes a particular session, API key or service account made to a memory store, the Claude API can narrow the store's version history to that writer. A session is selected by its ID, an API key by the key's ID, and a service account by its `svac_...` ID:

```
GET /v1/memory_stores/{memory_store_id}/memory_versions?session_id=...
GET /v1/memory_stores/{memory_store_id}/memory_versions?api_key_id=...
GET /v1/memory_stores/{memory_store_id}/memory_versions?service_account_id=...
```

All three are optional query parameters of the beta List Memory Versions endpoint.